**Reorganizing teams after a merger of departments**

Two departments at an insurance company are merging, and a systems administrator has to regroup the staff who use Claude. She also wants her script to see the roles that the company has defined for itself.

The Admin API beta for Claude Enterprise, announced on July 14, 2026, covers both needs, at different depths. It can manage groups and who belongs to them, so she can bring group membership in line with the new department. For custom roles, the announced capability is reading them, so her script can retrieve the roles to inspect them.

Both kinds of request need this header:

```
anthropic-beta: ce-user-management-2026-07-13
```

The beta is available to every Claude Enterprise organization.